**The embedding `input_type` parameter**

`input_type` is a parameter passed when generating embeddings, and it specifies whether the input text is a query or a document. Its possible values are "query" and "document". This description comes from the evaluation in the Claude Cookbook's Retrieval Augmented Generation (RAG) guide, published July 2, 2024, whose RAG system uses embeddings from Voyage AI.

```
input_type="query"
input_type="document"
```